**Q: We already have an Enterprise Admin API key with several other scopes on it. Will that get me into the Claude Tag API?**

Only if one of those scopes is a Claude Tag scope. The Claude Tag API (beta, Claude Enterprise organizations only) authenticates with an Enterprise Admin API key, and exactly two scopes open it:

- `read:claude_tag` grants every `GET` endpoint.
- `write:claude_tag` grants every `POST` and `DELETE` endpoint.

A key can carry either one or both. No other scope grants access, however broad it seems. A script that only lists resources needs `read:claude_tag`, while a script that looks things up and then changes them needs both scopes.